**I thought Claude Code always waits and continues after a usage limit. Why didn't it this time?**

It isn't always automatic. Claude Code skips starting the wait for a claude.ai usage limit reset on its own in three situations:

- **Remote Control or agent team teammate sessions.** Someone at that terminal can still start the wait.
- **A reset more than 24 hours away.** A weekly limit can reset days out.
- **An Opus or Sonnet limit while you're running a model from another family**, since your next turn may not hit that limit.

The third case has a carve-out: `opusplan`, and other model settings that run plan mode on the limited family, don't get that exception.